**Finding a company connector that seems missing from `/mcp`**

Jin Shapiro joined a company whose claude.ai organization has dozens of connectors (MCP servers added in claude.ai). She wants to try the design tool's connector in Claude Code, but `/mcp` shows only the two she has already used.

The rest are folded away. Claude Code collapses connectors she has never signed in to behind a row labelled `Show unused connectors`, placed at the end of the claude.ai section, so that a long organization-provisioned list doesn't fill the panel. Selecting that row expands them, and the design connector is there.

What decides visibility is whether she has ever signed in. A connector she signed in to earlier stays in view even when it needs re-authentication right now, so an expired sign-in doesn't push it behind the row.